**Get and Update Zoom Room account settings**

Get Zoom Room account settings and Update Zoom Room account settings are endpoints in the Zoom Rooms Account group of the Zoom plugin's granular OAuth scopes reference, found in Anthropic's knowledge-work-plugins repository. According to that reference, both use the resource name `account_settings`, the first with the `read` action and the second with `update`. Every scope has an `:admin` and a `:master` variant.

```text
zoom_rooms:read:account_settings:admin
zoom_rooms:read:account_settings:master
zoom_rooms:update:account_settings:admin
zoom_rooms:update:account_settings:master
```